**What results does Anthropic claim from GitLab's use of Claude?**

Anthropic's customer story on GitLab, which says the company chose Claude 3 models for its GitLab Duo AI features, lists three. The first is that several Claude-powered features were implemented across the GitLab platform for software development, deployment and security. The second concerns users, who got high-context and accurate code generation from Claude. The third concerns GitLab's own engineering team, whose development and deployment of AI features Claude accelerated.